**Agentic loop (Claude API): what repeats and what ends it**

"Agentic loop" names a `while` loop in your own code that wraps Claude API tool use. Each pass executes a tool that Claude requested and hands the output back in a new request. The exit test is the response's `stop_reason` field: the loop continues while it equals `"tool_use"` and ends as soon as it holds any other value. Real tasks often involve several tool calls, so a single request-and-reply pair falls short. In the Anthropic Python SDK the test is one line:

```python
while response.stop_reason == "tool_use":
    ...  # run the tool, return the result, request the next response
```